Three scripts at a catering company each construct their own `ClaudeAgentOptions(...)` for a menu-costing agent on every run, and the copies have drifted apart. The team wants one stored definition instead.

In Claude Managed Agents (beta), that per-run object from the Claude Agent SDK (called `options` in TypeScript) gives way to one creation call. The server then persists the agent and versions it, so nothing needs rebuilding at startup. In Python:

```python
agent = client.beta.agents.create(
    name="menu-costing",
    model="claude-opus-5-6",
    system="You estimate ingredient costs for catering menus.",
    tools=[{"type": "agent_toolset_20260401"}],
)
```

The same step is `ant beta:agents create` from the CLI or `POST /v1/agents` with curl. The team runs it once, and all three scripts then refer to the stored agent by `agent.id` when they open sessions.